Drafting a document that is ready for a client or for the courtroom can begin with a plain description typed into a prompt, with the rest handled through natural conversation in Claude. For this to work, Claude has to be connected to the firm's document automation engine. That connection is supplied by the Smarter Drafter MCP, offered as the Smarter Drafter plugin in the Claude marketplace.